**The Virtual Agent 5-Minute Runbook in the Zoom plugin**

Anthropic's GitHub repository anthropics/knowledge-work-plugins has a partner-built folder, and that folder holds the Zoom plugin, a Claude plugin for planning, building and debugging Zoom integrations. One of its files, `skills/virtual-agent/RUNBOOK.md`, is titled "Virtual Agent 5-Minute Runbook". It is a checklist for Zoom Virtual Agent integrations, arranged in five parts: credentials and product access, browser or WebView readiness, lifecycle order, native bridge (Android/iOS), and drift check.

The opening part covers credentials and product access, and it asks for three confirmations. The Virtual Agent license has to be active. The campaign or entry ID has to exist, and it also has to be published, so an ID that exists but is unpublished fails this check. The API key and the environment both have to be correct, and the runbook names two environment values, `us01` and `eu01`.

The closing part is the drift check, which looks at mismatched names and at an outdated command path. It has two items. The first is about names: the docs say `Virtual Agent`, while samples say `Virtual Assistant` or `LiveSDK`, and the runbook asks the developer to validate one naming against the other. The second is about the `openURL` command path, which the runbook says to treat as legacy/deprecated. DOM links or `window.open` are the preferred replacements.

Between those two ends sit the parts on what the browser or WebView permits, the order of SDK calls, and the bridge to Android and iOS code.